# A message to the Owner asking for an MCP tunnel token revocation, with notes

In Claude Enterprise, the people who run an MCP tunnel's installs switch them to a new connect token (the credential each tunnel client reads at startup), and an Owner or Primary Owner then revokes the old one. A request can look like this:

> Both installs of our tunnel now use the new connect token. Please open **Organization settings > Tunnels** in claude.ai and go to the tunnel's page. Find the old token by its partial **Token** value, and select **Revoke** in its three-dot menu. Tell us when it's done so that we can clean up.

**Before sending.** The first sentence has to be true of every install. Any install still on the old token disconnects when that token is revoked, so hold the message until the last one has switched.

**After the Owner replies.** Suppose the two installs are Helm releases in separate clusters:

- *Cluster east* uses a Secret that the team creates. The switch added a new Secret and changed `tunnel.connectTokenSecret` to name it. Delete the old Secret here, using the name recorded from that value during the switch.
- *Cluster west* has a secrets tool that wrote the new token into the existing Secret, after which a new `tunnel.tokenVersion` value restarted the pods. This cluster keeps its Secret, because the deletion step applies to clusters that received a new one.

**From then on.** Earlier revisions of the east install may still name the old Secret. Don't roll back to any of them after the revocation.

This sequence is for a planned replacement. If the token leaked, respond to the leaked credential instead, even on a research preview tunnel. For a planned replacement on an existing research preview tunnel, first read "Upgrading from research preview".